The intake interview run by `/privacy-legal:matter-workspace new <slug>`, in the privacy-legal plugin of Anthropic's claude-for-legal repository, covers seven items. It asks for the client (the party represented, or the internal business unit if in-house), the counterparty (there may be several), the matter type and the confidentiality level. It then asks for key facts in 2–5 sentences, matter-specific overrides to the practice playbook, such as "client requires 24-month LoL cap not 12", and the slugs (identifiers) of any related matters.